A developer behind a recipe-planning app has launched dozens of agent conversations while testing. She now wants to check on one, see all the others, change a few, and clear out the leftovers, and her spreadsheet of IDs no longer keeps up.

Claude Managed Agents covers this housekeeping with session operations. A session is the stateful resource that an agent works in, and once it exists she can retrieve, list, update, archive, or delete it. The operations are in beta under the beta header `managed-agents-2026-04-01`. They are offered in beta on four platforms: the Claude API, Amazon Bedrock, Claude Platform on AWS, and Claude Models on Google Cloud (Anthropic managed).

In the Python SDK, given a `client` and an existing `session`, a status check looks like this:

```python
retrieved = client.beta.sessions.retrieve(session.id)
print(f"Status: {retrieved.status}")
```

For the full inventory, `GET /v1/sessions` returns paginated results, newest first by default.